`googlecloud.ClientConfig{}` is the second argument of `googlecloud.NewClient`, the Go SDK function that builds a beta client for Claude Models on Google Cloud (Anthropic managed). The first argument is a context. The call yields a `*googlecloud.Client` together with an error, so it is assigned to two variables:

```go
client, err := googlecloud.NewClient(ctx, googlecloud.ClientConfig{})
if err != nil {
	return err
}
```

After the error check, `client` sends requests to the Anthropic-operated Claude API through a Google Cloud project.